**Q: When I get a user object back from the Zoom Video SDK for Web, how do I tell if their camera is on or whether they joined audio by phone?**

Read the fields of the `Participant` interface, the type that `VideoClient` methods such as `getCurrentUserInfo()` return. The Zoom plugin's navigation guide lists `userId` as a number and `displayName` as a string. Five fields are booleans: `bVideoOn`, `muted`, `sharerOn`, `bShareAudioOn` and `isHost`. For the camera, check `bVideoOn`. The `audio` field is different: it is not a boolean, and its value is one of `''`, `'computer'` or `'phone'`.

```js
const user = client.getCurrentUserInfo();
user.bVideoOn;
user.displayName;
user.audio; // '' | 'computer' | 'phone'
```